**Unified Claude: the merging of Chat and Cowork**

Chat and Cowork are coming together into a single, simpler Claude experience, according to Anthropic's on-demand webinar "Unified Claude: What it means for admins." The webinar calls the combined experience "unified Claude." The change spans three surfaces: web, desktop, and mobile.

Anthropic defines unified Claude by the range of work it holds. The company describes it as "one place for everything from asking a quick question to producing a deliverable with a full analysis." That phrase names the two ends of a range. A brief question sits at one end, and a deliverable backed by a full analysis sits at the other. In Anthropic's description, a person doing either kind of task, or anything between them, does it in the same place.

The webinar also states why Anthropic considers the merger an improvement, and the reasons are addressed to different groups in an organization. For a team, Anthropic's position is that one unified Claude is simpler. For end users, the company says unified Claude makes it easier to use Claude for work. For admins, Anthropic holds that one unified Claude is easier to govern. These three points are Anthropic's own claims about the product, presented in the webinar by speakers from its Product and Customer Success teams.